A grant-making foundation receives four hundred applications each cycle. Its developer built an agent on Claude Managed Agents to review them, then wrote a fragile script that splits the pile, starts many separate jobs, and stitches the summaries together.

Dynamic workflows, in beta since October 9, 2026 with the `managed-agents-2026-04-01` beta header, are meant for work with many pieces like this. The agent itself writes a workflow, which is a program that runs many agents in phases and combines their results. The server executes that program in the background as a workflow run.

To allow this, the developer sets the agent's `multiagent` field:

```json
{"type": "multiagent_20261001", "workflows": {"type": "enabled"}}
```

Splitting the applications and merging the findings can then live in the workflow that the agent writes, in place of the foundation's script.